To split costs among the shops that use her gift-card message writer, a developer queries her monitoring tool for every traced step with token counts and sums them per shop. Even a shop that sent only a handful of requests shows an oversized number.

The query is counting the same tokens repeatedly. In OpenTelemetry traces from the Claude API and the Anthropic SDK, a trace records a request as nested spans, each span being one step. Each request has its token usage on several of its spans, so a sum across all spans overstates what was used.

Traces remain a good way to track token spend, and token counts are present even in the default Metadata only content mode. The query has to count each token once, and Anthropic's OpenTelemetry guidance on counting tokens explains how to do that.